The Anthropic Education Report "How people check Claude's work" (September 2026) recruited its participants through Claude Academy registration emails. Everyone who registered for an AI Fluency course during the fielding window, the period when interviews were being collected, received a note in that email offering an optional research conversation. Participation was uncompensated and separate from course enrollment. Because registrants opted in, the sample was self-selected, and the report makes no prevalence claims beyond it.